**`cert_dir` and `jwt_svid_file_name` in spiffe-helper**

`cert_dir` is the directory where spiffe-helper writes the JWT-SVID file, and `jwt_svid_file_name` is that file's name. spiffe-helper is the sidecar that fetches JWT-SVIDs (signed workload JWTs) from SPIRE Agent. In this `helper.conf` for Claude API Workload Identity Federation, the two combine into `/var/run/secrets/anthropic.com/token`:

```text
agent_address = "/run/spire/sockets/agent.sock"
cert_dir      = "/var/run/secrets/anthropic.com"
daemon_mode   = true

jwt_svids = [{
    jwt_audience       = "https://api.anthropic.com"
    jwt_svid_file_name = "token"
}]
```

`agent_address` locates the Agent socket, `jwt_audience` holds Anthropic's audience value, and `daemon_mode = true` states the default explicitly.